# Design note: why a compaction request drops some params

**Context.** The Claude API's `compact-2026-09-04` beta lets the developer choose when a conversation is condensed. Sending the `compaction` param produces a single `compaction` block, which stands in for the messages it summarizes. Such a request never yields a reply, and most of the rules below follow from that.

**Params the API refuses alongside `compaction`.** The first is `context_management`. The others exist only to shape a reply, and there is no reply to shape:

- `stop_sequences`
- a `tool_choice` that forces a tool, meaning `any` or `tool`
- `output_config.format`, or the deprecated `output_format`
- the `output_config.format` of any entry in `fallbacks`

**What the tool runner does about them.** In the Anthropic TypeScript SDK, the runner from `anthropic.beta.messages.toolRunner()` handles this conflict for you. It omits those params from the compaction request and includes them again on the requests that follow. A runner configured with `stop_sequences` or a structured output format therefore needs no manual stripping and restoring.

**One exception is an error rather than an omission.** If `context_management` contains a `compact_*` edit, `runner.compactBeforeNextTurn()` throws. The order doesn't matter: scheduling a compaction first and then adding the edit through `setMessagesParams()` also throws.

**Why the runner has a method and not a param.** A runner's params accompany every request in its loop. A `compaction` param among them would make each request compact anew, so the param can't be set on a runner. The supported route is a scheduled, one-time call on a runner created with `betas: ['compact-2026-09-04']`:

```ts
runner.compactBeforeNextTurn();
```